Marisol runs operations at a mid-sized logistics firm. Several departments have started asking for software assistants that can carry out tasks for them, and she wants one place where those assistants get made, passed between teams, improved and kept under supervision. While browsing the Claude Marketplace, she finds Gumloop.

Gumloop is listed there as an AI agent platform with the label "Powered by Claude". Its listing sums up the product in one line: "Build, share, optimize and control AI agents across your company." Those four verbs match the parts of Marisol's problem. Her teams need to build agents, share them with colleagues in other departments, optimize them over time, and do it under company control. The listing frames all four as activities that span the whole company, which is the scope she has in mind.